Prompt caching and batch processing were the two techniques that Anthropic and Google Cloud planned to teach for managing cost and performance in a session set for November 17, 2026. On the agent-building side, the same agenda named the Advisor tool, Agent Skills, the Files API and code execution. Both topics belonged to the webinar titled "Build Agents with the Claude Platform on Google Cloud."